Changing how Claude Code is set up can be done from the prompt. To authenticate, move to another account or sign out, use `/login` and `/logout`. To adjust the theme, the editor mode or the defaults, open the settings with `/config` or its alias `/settings`. To check which model is active, or to change to a different one, type `/model`.